# Troubleshooting: 400 errors caused by thinking blocks in Claude API requests

**Symptom.** A follow-up request that includes thinking blocks (the reasoning entries from an earlier response's `content`) fails with a 400 error.

**Causes to check**

1. A run of consecutive thinking blocks was modified. Edited content, a changed order and a partly removed run are all rejected.
2. A thinking block ended up in a `user` message.
3. A `cache_control` field was attached to a thinking block.
4. The last thing in the request is a thinking block.

**Fix.** Take the response's `content` exactly as it was returned and append it to `messages` as one assistant message. If the request delivers tool results, all thinking blocks of the turn in progress have to be there.

**Cases that look suspicious but are fine**

- A block that `max_tokens` cut short is accepted, provided a `user` message comes after it. Without anything after it, the request ends on a thinking block, which is cause 4.
- Text inserted into an empty thinking block raises no error. The API disregards it, so it is also no way to pass information to Claude.
- Under adaptive thinking, an assistant message that lacks any thinking block is valid, even when it was produced by a model or setting that did no thinking.

**If history trimming is involved.** Dropping the thinking from earlier turns is allowed only outside a tool loop, and never for a block positioned between two blocks that remain. The recommended course on a later user turn is to send everything, since the API retains or strips blocks according to the model and bills nothing for the stripped ones.